**Error codes for MCP `completion/complete`**

`completion/complete`, the Model Context Protocol (MCP) request for argument suggestions, can fail in several common ways, and servers SHOULD answer with standard JSON-RPC errors:

- `-32601` is method not found, used when the capability is not supported.
- `-32602` is Invalid params, used for an invalid prompt name.
- `-32602` is also used when required arguments are missing.
- `-32603` is Internal error, used for internal errors on the server.